**Q: Okay, I got my first batch of organization keys back from the Claude API. How do I walk through the rest, and how will I know when I'm done? Can I go backwards too?**

Each response from List API Keys (`GET /v1/organizations/api_keys`) carries what the next request needs. To move forward, take `last_id`, the last ID in the `data` list, and send it as the `after_id` query parameter. To move backward, take `first_id`, the first ID in `data`, and send it as `before_id`.

Check the boolean `has_more` to decide whether to continue. It reports whether more results exist in the requested page direction, so on a `before_id` request it refers to earlier pages. Stop the loop once it is false.